# Design note: visible outcomes in Claude Code agent view

Agent view (`claude agents`, research preview) tracks background sessions that run while nobody is watching. Several changes in v2.1.211 and v2.1.216 replaced silent or dead-end behavior with something a person, or the session itself, could see.

**Missing transcript.** A stopped session that had been backgrounded from another conversation before its first response finished used to open as a blank conversation under the same session ID. v2.1.211 refused the attach with `This session has no saved transcript`, and opening that row from agent view put the refusal in the footer.

**Refused delete.** The row once reappeared without explanation. v2.1.211 showed the reason on it, with the git error when the worktree couldn't be removed. A session whose worktree git no longer recognizes became deletable, and the leftover directory's path was named.

**Crash restart.** From v2.1.211 the session was told it had been restarted. A restarted `←` or `/background` session left an interrupted response alone if it was older than about an hour.

**Bad names.** When the session-naming reply answered or refused the prompt instead of labeling it (a mostly-link prompt, for example), v2.1.211 discarded it and kept a name from the prompt text.

**Missing agent.** v2.1.216 restored the system prompt and tool restrictions of a resumed or restarted backgrounded `--agent` session, looking in the session's own directory first when the workspace is trusted. If the agent no longer existed, the session continued on the default tools and system prompt with a visible warning, where it had previously reverted silently.

**Unattended commands.** `/install-github-app` and the `/mcp` settings list were refused outright with nobody attached from v2.1.208 through v2.1.215. v2.1.216 listed the session under `Needs input` with the command named; attaching and re-running continued it.